Grace runs the IT help desk at a small game studio, and two requests arrive in one morning. An artist says Claude's panel in VS Code is misbehaving, and Grace needs diagnostic detail. A programmer is signed in with the wrong account and can't see how to leave it.

Each request maps to a command in the Claude Code VS Code extension. Show Logs displays the extension's debug logs, which is where Grace looks for the artist's problem. Logout signs you out of your Anthropic account, which is what the programmer needs.

Neither command has a keyboard shortcut or a listed minimum version. Most of the extension's commands run by name from the Command Palette: press `Cmd+Shift+P` on Mac or `Ctrl+Shift+P` on Windows/Linux, then type "Claude Code".